A nonprofit's admin chatbot lets staff paste an identifier to look up a Claude plugin. Every failure shows the same "something went wrong" message, and staff cannot tell a wrong paste from a plugin that isn't there.

The Plugins API, available to Claude Enterprise organizations only, separates the two cases by status code on requests such as `GET /v1/organizations/plugins/{plugin_id}`. A `plugin_id` that lacks the `plugin_` prefix returns `400`. Pasting a marketplace ID that starts with `marketplace_` would do this. A `plugin_id` that carries the prefix but is not in your organization's inventory returns `404`.

The chatbot can test for the prefix before calling and explain that a plugin ID looks like `plugin_01Hq3vX8kZcN2mB7pR4tY9wL`. On a `404`, it can say that the organization's inventory has no plugin with that ID and offer results from `GET /v1/organizations/plugins`.